When customers should cover the Claude usage inside a product through their own Claude organization, the feature to use is Linked billing. When users should register and log in with an existing Claude account, the feature is Signing in with Claude. One concerns who pays and the other concerns account access, and both are among the features built on Claude Platform OAuth, which is in beta.